Daniel, a QA lead, found last sprint's test dashboard in a list inside Claude Code, selected it, and pressed `Enter` expecting a browser tab. No tab opened. All he wanted was a quick look and a link to paste for a colleague.

The list comes from the `/artifacts` command, which shows Claude Code artifacts, the live web pages published to claude.ai on Pro, Max, Ultra, Team, and Enterprise plans. What `Enter` does there depends on the selected artifact. If it isn't attached to the current session, `Enter` attaches it, which is what happened to Daniel. If it's already attached, `Enter` opens it in the browser.

Two other keys match what he wanted. Pressing `o` opens the selected artifact in his browser, and pressing `c` copies its link for the colleague.